A stdio server launched by MCP Inspector v2 runs as your user, so file permissions do not hide the Inspector's unencrypted secrets from it or from any other program under that account. Root gets through too, as do `docker` group members on a container host and anyone holding a backup, snapshot, synced home directory or commit containing the file. Only other non-root users are blocked, and only while the permissions last. Those are the limits of a keyless `secrets.json` written with mode `0600`.